**Worked example: installing a directory extension in Claude Desktop**

Marta wants Claude Desktop to work with a tool outside the chat. The mechanism for that is the Model Context Protocol (MCP), an open protocol that links LLM applications to external tools and data sources. Claude Desktop installs local MCP servers as packages called desktop extensions.

She opens Settings > Extensions and clicks "Browse extensions", which displays the directory of Anthropic-reviewed tools. She selects the one she wants and clicks "Install".

The installation fails. Three checks apply when an extension won't install: whether Claude Desktop is the latest version, whether the extension file is corrupted (re-downloading it settles that), and whether the disk has sufficient space. Marta finds that her copy of Claude Desktop is out of date, so she moves to the latest version and tries again.

This time the install succeeds. The extension requires an API key, which she enters in its settings. No other step remains, because a configured extension becomes available in conversations automatically.

To confirm the connection, Marta clicks the "+" button at the bottom of the chat box and selects "Connectors". Her server appears in the list of connected MCP servers along with its tools. Had it been missing, she could have opened Developer settings under Desktop app, where connection status and logs for MCP servers are shown.